Retrieving, updating or deleting a memory in a Claude API memory store (beta) is done by passing the memory's ID. A memory's path, such as `/projects/foo/notes.md`, can change, while the ID remains constant through that change. The value begins with `mem_` and is found in the `id` field of the memory object, including the object that the Create a Memory endpoint returns.